The IT group at a marine-charter company sends back three questions about a request for a new sign-in application: does it need a secret, which grant does it use, and what address receives the user afterward? The requester is the engineer who runs the company's self-hosted Claude Managed Agents server and wants developers to log in with `cma-server-admin login`.

That command relies on a native ("public") application in the identity provider, and the answers are short:

* Client secret: none.
* Grant: the authorization code grant with PKCE.
* Redirect URI: `http://127.0.0.1/callback`.

The third answer has exceptions. Microsoft Entra ID needs `http://localhost/callback`, and a provider that requires the port in the redirect URI needs a fixed one, such as `http://127.0.0.1:8123/callback`. In those cases developers add a matching `-listen` flag to the login command. Once the application exists, the engineer adds it to the provider's issuer entry and restarts the servers.